**Questions and answers on Claude Managed Agents**

**What is it?**
Claude Managed Agents is Anthropic's suite of composable APIs for building and deploying production-grade agents. It combines production infrastructure with an agent harness (the machinery that runs the model's loop of tool calls and results) tuned for performance.

**How quickly can a team ship with it?**
Anthropic's claim is that the path from prototype to launch takes days rather than months.

**Why does it emphasize infrastructure?**
Anthropic's Applied AI team, which sits where product, research and customers building on Claude meet, identifies infrastructure as the difference between a prototype and a production agent. Its list of needs includes somewhere to run code, credentials for data access, observable sessions and capacity that scales with usage. It also notes that security, state management, permissioning and harness tuning frequently consume teams' development cycles.

**What does separating the harness from the sandbox achieve?**
The sandbox is where code executes, and keeping it apart from the harness has three stated results. Reasoning can begin before a container exists, credentials stay far from the sandbox, and a full run can be rebuilt at any point from its session, the log of the run's calls and results.

**Why should a harness change when the model does?**
Anthropic offers an example from its own work. An agent on Claude Sonnet 4.5 showed "context anxiety": it hurried to finish near the end of its context and left available room unused. Anthropic added context resets to the harness in response. With Claude Opus 4.5 the behavior had disappeared, so the resets were just overhead. Anthropic's conclusion is that the agent breaks down when its harness fails to keep pace with model intelligence.